**I'm new to Claude Managed Agents. To fetch an agent over the API, do I put its name in the URL, like "My First Agent"?**

Put the ID there instead. The beta Get Agent endpoint of the Claude API, `GET /v1/agents/{agent_id}`, has a single path parameter, `agent_id`. It is a string holding the unique identifier of the agent you want. An agent ID looks like `agent_011CZkYpogX7uDKUyvBTophP`, so the path for that agent is:

```
GET /v1/agents/agent_011CZkYpogX7uDKUyvBTophP
```

The name is a separate field on the returned object. In the documented sample response, `id` is `"agent_011CZkYpogX7uDKUyvBTophP"` and `name` is `"My First Agent"`.